**Error reference: `cmek_key_network_blocked` (400)**

`cmek_key_network_blocked` points at network rules. This 400 error tells you that network access controls on your key management service, such as a KMS firewall or an IP allowlist, stopped Anthropic's request for your customer-managed encryption key (CMEK). The key may have nothing wrong with it. Fix the error by allowing Anthropic's published IP addresses in the network rules of the key management service. If those rules already look correct, contact Anthropic support.